Fatima noticed `Stop Task` in a Claude Code transcript and copied those words into a deny rule, a permission rule that prevents Claude Code from using a tool. The tool kept running, and a warning appeared at startup.

The name shown in the transcript and permission dialog is a label, and it can differ from the tool's canonical name. Permission rules and hook matchers don't match labels, so a rule written as `Stop Task` matches nothing. The canonical name of that tool is `TaskStop`:

```json
{
  "permissions": {
    "deny": ["TaskStop"]
  }
}
```

For deny and ask rules, Claude Code's startup warning reports this mistake, which is what Fatima saw. The Claude Code tools reference lists the canonical names to use when she writes her next rule or hook matcher.